Not every Claude model has to be tested by trial to learn whether thinking can be switched off. Starting October 5, 2026, a router that picks among models could look this up before sending `thinking: {type: "disabled"}`. It would call the Models API, either `GET /v1/models` for the whole list or `GET /v1/models/{model_id}` for one model, and inspect `capabilities.thinking.types.disabled`.